Mariam maintains a research agent built on the Python Claude Agent SDK. Her code sets one token number for Claude's internal reasoning, and she wants some jobs to run with reasoning off and others with it on. A single numeric cap expresses that choice poorly.

The `thinking` field of `ClaudeAgentOptions` fits. Version 0.1.36 of the Python SDK added it for fine-grained control over extended thinking, which is the reasoning Claude does internally. The field came with three `ThinkingConfig` types: `ThinkingConfigAdaptive`, `ThinkingConfigEnabled` and `ThinkingConfigDisabled`. Mariam picks one of them per job and passes it as `thinking`.

The same release deprecated `max_thinking_tokens` and gave `thinking` precedence over it. If Mariam leaves her old token number in place while also setting `thinking`, the `thinking` value wins, so she moves her configuration to the new field.